An engineer at a solar-panel installer wants the first five agents from a long list. Cutting the output with `head` leaves her with a few opening lines of a single record. She also wonders whether she is seeing only the first page of results.

Both concerns have simple answers in Claude Platform's `ant` CLI. List endpoints auto-paginate, so the command fetches further pages without a loop in her script. The truncation happens because piped list output defaults to indented JSON, where one item spans many lines. `--format jsonl` prints each item as one line of JSON, which lets line-based tools such as `head` and `grep` return whole items:

```bash
ant beta:agents list --format jsonl | head -5
```

Agents are a beta resource, hence the `beta:` prefix. `jsonl` is the format to use whenever a script parses list output.